Screening recruiting interviews is possible with a prompt to Claude such as "Compare how each candidate answered the design question." For a webinar or training call, a request like "Key points from Thursday's onboarding session." asks for notes. Recapping a standup or team meeting, and getting ready for a 1:1 or performance review by summarizing earlier 1:1s, round out this group of tasks. Each is a suggestion from the marketplace listing for the tl;dv connector, which reads what the tl;dv meeting recorder has already captured.